An employee perks app is adding discounted car insurance, and its pricing code needs five values, three of them whole numbers. The developer had been spelling this out in a paragraph of prompt text. With tool use on the Claude API, those rules go in the tool's `input_schema`, which describes the arguments Claude supplies.

Anthropic's car insurance chatbot example, written for the Anthropic Python SDK on `claude-opus-5-6`, defines `get_quote` with `make` and `model` as `"string"`, and `year`, `mileage` and `driver_age` as `"integer"`. Every property carries a short description, and all five appear under `required`:

```python
"input_schema": {
    "type": "object",
    "properties": {
        "make": {"type": "string", "description": "The make of the vehicle."},
        "model": {"type": "string", "description": "The model of the vehicle."},
        "year": {"type": "integer", "description": "The year the vehicle was manufactured."},
        "mileage": {"type": "integer", "description": "The mileage on the vehicle."},
        "driver_age": {"type": "integer", "description": "The age of the primary driver."},
    },
    "required": ["make", "model", "year", "mileage", "driver_age"],
}
```